**Q: In a Claude Code mod, how do I run code on every tool use without blocking the tool?**

Register a `tool.call` hook in the mod's hooks module, the JavaScript file `hooks/register.js`. A mod is a plugin whose event handlers, called hooks, run inside Claude Code. This one counts tool calls:

```javascript
let calls = 0

export function register(on) {
  on('tool.call', async ($, e, next) => {
    calls += 1
    $.ui.invalidate('ui.render')
    return next(e)
  })
}
```

Claude Code calls the exported `register(on)` once, when the mod loads. The `tool.call` hook then runs each time Claude is about to use a tool. `$.ui.invalidate('ui.render')` asks Claude Code to draw the interface again, and `return next(e)` lets the tool run as usual. Because `calls` is declared at the top of the file, other hooks in that file share it.